A sales assistant for a software vendor has the product overview on hand and looks up pricing through a tool. The developer wants one request in which Claude can cite both.

The Claude Messages API accepts `search_result` blocks (your own citable content) in both places. With the Python SDK, pass the tool in `tools` and send three messages. The `tool_use_id` must match the `tool_use` block's `id`, and both results enable citations:

```python
from anthropic import Anthropic

client = Anthropic()

tool = {
    "name": "search_knowledge_base",
    "description": "Search the company knowledge base for information",
    "input_schema": {
        "type": "object",
        "properties": {"query": {"type": "string"}},
        "required": ["query"],
    },
}

def result(source, title, text):
    return {"type": "search_result", "source": source, "title": title,
            "content": [{"type": "text", "text": text}],
            "citations": {"enabled": True}}

response = client.messages.create(
    model="claude-opus-5-6",
    max_tokens=1024,
    tools=[tool],
    messages=[
        {"role": "user", "content": [
            result("https://docs.company.com/overview", "Product Overview",
                   "Acme Dashboard is a monitoring tool for distributed systems."),
            {"type": "text", "text": "What does Acme Dashboard do, and what plans is it available on?"},
        ]},
        {"role": "assistant", "content": [
            {"type": "tool_use", "id": "toolu_01A09q90qw90lq917835lq9",
             "name": "search_knowledge_base",
             "input": {"query": "Acme Dashboard pricing plans"}},
        ]},
        {"role": "user", "content": [
            {"type": "tool_result", "tool_use_id": "toolu_01A09q90qw90lq917835lq9",
             "content": [result("https://docs.company.com/pricing", "Pricing Plans",
                                "The Starter plan is $10 per user per month.")]},
        ]},
    ],
)
```